**IAM permissions for the Claude apps gateway Bedrock upstream**

The Amazon Bedrock upstream of Claude apps gateway, which relays Claude Code requests to Bedrock, needs an AWS principal with two actions: `bedrock:InvokeModel` and `bedrock:InvokeModelWithResponseStream`. Grant them on both the `inference-profile/us.anthropic.*` ARNs and the underlying `foundation-model/anthropic.*` ARNs. There is an account-level requirement as well: Anthropic's one-time use case form must be submitted from the Bedrock console's Model catalog.